**Grounding Claude's answers about a codebase**

Hallucinations are less common in agentic coding with Claude's latest models, and the prompting guidance for current models (Claude 4.6 and later included) offers a way to cut them more. The prompt tells Claude never to speculate about code it hasn't opened, to read any file the user mentions plus other relevant files ahead of replying, and to make no claims about code before investigating unless it is certain of the answer. Anthropic's sample wraps these rules in `<investigate_before_answering>` tags, and its first sentence is "Never speculate about code you have not opened."